**How do I give a subagent an extra MCP server and a memory source?**

Q: I'm setting up a subagent in the Python Agent SDK. It needs one more MCP server, and I also spotted something about memory. Will adding a server wipe out the inherited ones?

A: Inherited servers stay. `AgentDefinition` has an optional `mcpServers` field whose entries are added to any MCP servers the agent inherits. An entry can be either a server name or an inline `{name: config}` dict. The separate optional `memory` field sets the agent's memory source and takes `"user"`, `"project"` or `"local"`.

```python
from claude_agent_sdk import AgentDefinition

agent = AgentDefinition(
    description="Reviews code changes",
    prompt="You are a code reviewer.",
    mcpServers=["my-server"],
    memory="project",
)
```

In this example, `my-server` is a placeholder for your server's name.